**Four misconceptions about updating a Claude Tag Bundle's repositories**

Each Bundle has a write access list (`repositories`) and a read-only list (`read_only_repositories`), both changed through Update Bundle Repositories. The Claude Tag API is a beta for Claude Enterprise organizations only and uses the header `experimental-claude-tag-2026-10-21`.

**"The API leaves entries from claude.ai alone."** It doesn't distinguish them. Whatever is missing from a list that you send gets removed, wherever it was added. If you work from a saved copy, fetch the current list and merge in the entries worth keeping before you send.

**"Adding a repository to the other list moves it."** A request with just one list can't add an entry covering a repository that the Bundle holds in the other. Send the pair, here promoting `acme/tools` out of read-only:

```json
{
  "repositories": ["acme/api", "acme/tools"],
  "read_only_repositories": ["acme/handbook"]
}
```

**"Deleting a write entry removes the repository from the Bundle."** Not if a person granted it both write and read-only access in claude.ai. The read-only grant then appears in the read-only list. Sending both lists without the repository removes the two grants together.

**"Any successful request refreshes the names that the Bundle stores."** A Bundle records each repository's name as of the last change to the list holding it, and that stored name affects when the API accepts a former name. A request that changes nothing leaves stored names as they were. So does a request that only removes entries, in two situations: the organization stores data outside the US, or it uses, might use, or couldn't be checked for a customer-managed encryption key (CMEK).